**Two create requests compared: a bare Claude Managed Agents session and a loaded one**

Both TypeScript calls below are valid. The first carries only what `client.beta.sessions.create()` demands, the ID of an existing agent and the ID of an environment (the container template):

```ts
const bare = await client.beta.sessions.create({
  agent: agentId,
  environment_id: environmentId,
});
```

The second adds three of the seven optional parameters. The four it still omits are `title`, `resources`, `async_tools` and `metadata`.

```ts
const loaded = await client.beta.sessions.create({
  agent: agentId,
  environment_id: environmentId,
  vault_ids: [vaultId],
  budget: { type: "limit", max_list_cost: { amount: "500", currency } },
  initial_events: [
    { type: "user.message", content: [{ type: "text", text: "Summarize the open issues." }] },
  ],
});
```

Here `vaultId` and `currency` come from the application's configuration.

**First events.** The bare session registers as `idle` and does nothing until a second request sends it an event. The loaded one receives its events through `initial_events`, processed in list order, so creating and first sending take one call. A non-empty list creates the session directly in `running`. The array accepts only `user.message` and `user.define_outcome`, up to 50 events.

**Spending.** The `budget` object sets a hard dollar cap on what the session may spend. Its `amount` counts cents, so "500" limits the loaded session to $5, not $500.

**Secrets.** Each entry in `vault_ids` has the form `vlt_*`. A vault provides MCP credentials that refresh automatically and `environment_variable` secrets that are substituted at egress. The bare session cannot gain vaults through an update, since update requests that set `vault_ids` are rejected.